Minutes after creating a fresh Google Cloud project, a developer for a knitting-pattern marketplace runs the Terraform file from the Claude Console, and Google Cloud refuses the bucket. Her instinct is to wipe the folder and begin again elsewhere.

She should keep the folder. This is the setup for customer-owned storage, the Enterprise Frontier Safeguards (beta) feature that keeps a workspace's Sealed Safety Data in a bucket in the customer's own cloud account. When the project is new and Google Cloud refuses a grant or the bucket, the fix is to wait 10 minutes and run `terraform apply` again.

Some failures have their own fixes, such as a tainted grant, a taken bucket name, or a refusal by an organization policy. For an apply or **Test setup** failure without a specific fix, she applies again from the same folder with the same values.